**`.devcontainer/devcontainer.json` for Claude Code**

The file `.devcontainer/devcontainer.json` in a repository is where Claude Code gets added to a dev container, the project's isolated Docker environment. Save this content there:

```json
{
  "image": "mcr.microsoft.com/devcontainers/base:ubuntu",
  "features": {
    "ghcr.io/anthropics/devcontainer-features/claude-code:1.0": {}
  }
}
```

If the file already exists, add only the `features` block to it. The `image` line should be replaced with your project's base image, or removed when the existing file uses a Dockerfile. Rebuild the container afterwards.